**Briefing: The Three Calls in a Migration Feasibility Report**

`prompts/00-feasibility.md` in the Claude Code Migration Kit (GitHub repository anthropics/code-migration-kit-with-claude-code) asks Claude to make three calls about the repository being considered for a language migration. Each one must end in a single committed line naming the files that forced it. As the prompt puts it, "a call without file paths is no call."

*Call 1: structure-preserving or redesign?* The question is whether the architecture translates one-to-one into idiomatic code in the target language, or whether the move demands restructuring.

*Call 2: what does verification cost?* The current build and typecheck are timed as the baseline, and the report states the scaling assumption behind its estimate for the target language.

*Call 3: do the tests survive?* Tests are counted in two groups, with three examples of each. Those that hit the public surface come along to the new language. Those that import internals die with the old one.

The third call is described as "a gate, not an observation." The reason given is that a migration has no exit condition without a judge, meaning something that runs against both the old and the new code through the public surface. Surviving tests can be that judge if there are enough of them.

When too little survives, the report's verdict must name "build the judge first" as a task that comes before Step 1 of the kit's six-step process. That task is run with `prompts/00b-judge-setup.md`, between the feasibility gate and Step 1. The report also has to sketch the parity scenarios that would be checked against the old code, and that sketch becomes the seed for the judge-setup prompt.